**Is eager tool-input streaming a request option or a tool option in the Ruby SDK?**

*Also curious about Go, Java, C# and PHP, since we run a few of those against the Claude API.*

It belongs to the individual tool. In a Ruby `BaseTool` subclass, write:

```ruby
tool_options eager_input_streaming: true
```

Across the Go, Java, Ruby, C# and PHP SDKs the field sits on the tool param type, spelled according to the language: `EagerInputStreaming`, `.eagerInputStreaming(true)`, `'eagerInputStreaming' => true` or `eager_input_streaming:`. Set it on user-defined tools in streamed requests, where input fragments then arrive as they are generated. It is not a valid field on server tools such as `web_search`. The API no longer validates that input, and Ruby `BaseTool`, Java annotated classes, Go struct tags and PHP `BetaRunnableTool` do not fully check it, so validate inside `run`.